While wiring up the join screen of an iOS app for a language-exchange service, Daniel asks his server colleague what exactly will come back when the app asks to enter a video session. He wants to know which values he can count on reading from the reply.

The Zoom plugin's Video SDK Token Contract Test Spec, in Anthropic's knowledge-work-plugins repository, lists three output fields and marks all of them required:

- `token`: a short-lived Video SDK JWT (JSON Web Token), which the client uses to join the session.
- `expiresAt`: an absolute expiration timestamp for that token.
- `sessionName`: the join session identifier, echoed back.

Since the same contract serves Android, iOS, macOS and Unity clients, Daniel's teammates on the other platforms can expect these three fields as well.